**A late result after an empty, omitted or compacted response**

A late result, sent for an async tool call later in a Claude Messages API conversation, can invalidate the prompt cache depending on the response before it.

* After an empty response, or one that the developer left out, invalidation can reach from the previous result on.
* Directly after a response that ends at a `compaction` block, invalidation can reach from the call's latest result before the block on.

Outside such cases, a late result usually leaves cached content unchanged.